`ca.pem` is the file that holds your own certificate authority's certificate for self-hosted Claude Managed Agents on Docker Compose, in the case where `.env` doesn't set `SSL_CERT_FILE` yet (if it does, add the certificate to that file instead). Save `ca.pem` beside `docker-compose.yml`, run `chmod go+r ca.pem`, and uncomment the mount to `/etc/cma-server/ca.pem`. Add that mount to the `cma-server` service's own `volumes:` list too, if it has one. In `.env`, set:

```text
SSL_CERT_FILE=/etc/cma-server/ca.pem
```

Restart the server afterward. With every upgrade, copy `ca.pem` and redo the `docker-compose.yml` edits before starting the new stack.